**Q: The org-wide plugin totals are nice, but my manager wants to see it per person. Can the API split it up?**

It can, with `group_by[]`. The Claude API's beta `GET /v1/organizations/analytics/plugins` endpoint breaks usage out by member (`user_id`), by role-based access control group (`rbac_group_id`) or by product surface (`product`).

```
GET /v1/organizations/analytics/plugins?date=2026-03-02&group_by[]=user_id
```

Each grouped row carries the values of the dimensions you requested as additional fields, so you can tell which member a row belongs to. Pagination works just as it does for ungrouped responses: follow `next_page`. The parameter allows at most 100 entries, and a dimension outside those three returns a 400 error.